Narrowing a Claude API usage report to one workspace, or splitting it by model, relies on the same set of dimensions. A Claude Console organization can either filter or group on speed, data residency, context window, service tier, model, workspace and API key. These options are part of the legacy Usage and Cost API's usage endpoint, `/v1/organizations/usage_report/messages`.